Claude 3 Opus was available to Pro and Enterprise users of Cody, Sourcegraph's AI coding assistant, according to Anthropic's Sourcegraph case study. The case study described Opus as Anthropic's most powerful model, with industry-leading coding abilities and long-context recall accuracy. Developers also had the option of Claude 3 Haiku, which the case study called Anthropic's fastest model, for use cases where rapid responses were critical.